Duration, resolution, audio on/off and aspect ratio are the generic settings that users most likely want to override in a generated video, according to the QuickDesign skill in anthropics/claude-plugins-community. Changing such settings is hard after a job begins, and the job itself consumes tokens and time. A complete brief doesn't remove the problem, because a confirmation pass can still catch those four. This is why the skill has Claude present a plan summary, its Gate 1, ahead of any paid generation.